Before implementing a call such as `POST /dialer/call-lists`, a developer should look up the exact scopes on that operation's Zoom API Hub page. This advice comes from the Zoom plugin for Claude, whose `references/auto-dialer.md` file notes that scopes are named per operation and often use granular names. The check applies operation by operation across the Zoom Auto Dialer API.